Before inviting testers, a startup founder who codes her own tools wants a checklist for the authorization side of her Zoom chat app's Marketplace setup. The Rivet getting-started pattern in the Zoom plugin of Anthropic's knowledge-work-plugins repository gives two requirements under its required Marketplace wiring. First, the OAuth redirect URI must exactly match `installerOptions.redirectUri` plus the callback path behavior; `installerOptions` is the option object on the Zoom Rivet `TeamChatClient` that configures OAuth installation, and the pattern fills `redirectUri` from `RIVET_REDIRECT_URI`. Second, the app must include all scopes needed by its `endpoints.*` calls, meaning the API calls made through the client's typed wrappers. She compares the two URIs character by character, then lists each `endpoints` call she makes and adds its scopes.